The code execution tool, when added to a Claude API request for a supported model such as `claude-opus-5-6`, lets Claude evaluate whether running code would help answer the question. Claude runs code when computation or file handling is useful. That covers non-trivial math (large numbers, many steps, precision-sensitive results), data analysis, file parsing, visualization, algorithm execution, and simulation. Explicit requests to "run," "compute," or "execute" also lead Claude to run code.